While reviewing a teammate's pull request, Imani notices the same field name used twice under a Claude Tag channel's reply mode data. She wonders whether it is a copy-paste mistake or whether the two values mean different things.

The repetition is correct. In the Anthropic Terraform provider, currently in public beta, the `anthropic_beta_claude_tag_slack_channel` resource describes a Slack channel set up for Claude Tag, and it exposes `slack_channel_id` in two places under `sources.reply_mode`:

- `sources.reply_mode.slack_channel.slack_channel_id` holds the channel's identifier.
- `sources.reply_mode.slack_parent_channel.slack_channel_id` holds the parent channel's identifier.

Both are read-only strings, and both start with `slch_`. Since the name, type and prefix match, only the enclosing attribute tells Imani which channel a value refers to. She should also keep these apart from Slack's own channel identifier, `channel_id`, which starts with `C` or `G`, such as `C0456EFGH`.